**Default reach of a new connector in Claude Tag**

The Claude's connectors tab in Claude Tag gives wide reach to the first credential added for a service. For Linear, that first credential is on in every workspace and channel from the moment it is saved. An admin who wants the Linear connector to have narrower reach should work that out before clicking **Connect**, since saving is what turns it on everywhere.